**Q: I'm close to shipping my Electron app on Zoom's Meeting SDK. I assume the SDK and API names I've been coding against might not match every version, so I should double-check them first. Right?**

Right. The Meeting SDK Electron preflight runbook, part of the partner-built Zoom plugin in Anthropic's knowledge-work-plugins repository, warns that SDK and API names can drift by version. It tells you to validate current names against the docs or the raw-docs before release. The official documentation it lists is https://developers.zoom.us/docs/meeting-sdk/electron/. The raw docs it lists in the repository are at these paths:

```
raw-docs/developers.zoom.us/docs/meeting-sdk/electron/
raw-docs/marketplacefront.zoom.us/sdk/meeting-sdk/electron/
```